Nine schools in a private education trust each have a Claude Enterprise organization under one parent. A developer building the trust's IT overview logs in to each in turn and copies red and green marks by hand.

The Security posture results endpoint in the Compliance API replaces the copying, and it is meant for reporting across the organizations under a parent. Security posture rates recommended settings and practices, called controls. One call covers one organization, so the overview makes nine calls, with a key holding `read:compliance_org_data` or `read:org_audit`. For every control listed, the response carries:

- `id`, the identifier, identical in every organization
- `display_name`
- `rating`: `passed`, `failed`, `not_attested` or `descriptive`

Results describe the moment of the request and include no history. The response also leaves out some controls and some attestations.